DSAR Responder and DPA Reviewer are agents in the `privacy-legal` plugin of Anthropic's Claude for Legal. DSAR Responder drafts acknowledgments and substantive responses to a DSAR (data subject access request) within statutory timelines. DPA Reviewer reviews a DPA (data processing agreement) against the team's playbook, as controller or as processor. An attorney reviews the drafts before anything is sent or relied on. The agents' commands, respectively:

```
/privacy-legal:dsar-response
/privacy-legal:dpa-review
```